**SDK CLIENT spans for the Sessions API**

`anthropic.sessions.create`, `anthropic.sessions.events.stream` and `anthropic.sessions.events.send` are examples of the CLIENT spans that the Claude SDK emits when you trace a Claude Managed Agents session with OpenTelemetry. The SDK produces one such span per Sessions API request. Every request also carries a `traceparent` header, and the Claude API attaches its own spans under it, which pulls the API's turn spans into your application's trace. The API's spans are available on the Claude API only and arrive through a destination registered in the Console. The tracing is in beta, so names and attributes can change between versions.